What happens when an admin sets a monthly spend limit of `"50000"` for a Claude Enterprise member and later sets `"75000"` for the same member? The later amount replaces the earlier one in place, and no delete has to come first. This follows from how the Spend Limits API, limited to Claude Enterprise organizations, defines its write endpoint: `POST /v1/organizations/spend_limits` is an upsert (create or overwrite) keyed on the `(scope, period)` pair. Both calls use an Enterprise Admin API key scoped to `write:spend_limits`.